Waiting more than a day to fetch exported Claude data means finding a dead link: the window is 24 hours, counted from the link's creation, and a second use may fail even within that time. Downloading immediately avoids both problems. For most users, running the data export again produces a fresh download link, but that option is unavailable when the email was sent because their personal account closed.